A developer builds a product on Claude Platform and keeps a record for each of her end users. She held off scripting around those records while they were in beta, and she now wants to see which ones have enforcement activity.

The Anthropic CLI (`ant`) covers this through User Profiles, in three steps:

- 1.43.0 (2026-10-19) made User Profiles generally available.
- 2.1.0 (2026-10-21) added enforcement status, actions and a filter to user profiles.
- 2.4.0 (2026-10-26) added `user_profile_id` to External Keys and Workspaces.

For the enforcement status and filter she needs 2.1.0 or later, and for `user_profile_id` on External Keys and Workspaces she needs 2.4.0 or later. Moving up from 1.43.0 passes through 2.0.0, whose support for API version `2026-10-21` was marked as a breaking change.